**Where does the `thinking` config go in a Managed Agents agent definition? And how do I read the reasoning from a session?**

It doesn't go anywhere: an agent in Claude Managed Agents has no `thinking` field. Thinking, the reasoning Claude does before it answers, is always on there, and Managed Agents sets its configuration. Your control is effort, the setting for how readily and deeply Claude thinks, which you set on the agent's model.

As for reading it, a session emits an `agent.thinking` session event to report that thinking is taking place. That event contains no text, so it signals the activity without giving you the reasoning or a summary of it.